**Does `/ultrareview --post` in Claude Code still spin up a second cloud session just to leave the comment on my pull request?**

No, that changed in Claude Code 2.1.269. Before that version, the command started a second cloud session to post the PR (pull request) comment. Since the change, it posts the comment directly when the review findings arrive, and it prints the link to the comment. The command in question is:

```
/ultrareview --post
```

The 2.1.269 change thus has two visible parts: no second cloud session is started for posting, and a link to the posted PR comment appears in the output.